For pull request review to compare a diff with what was intended, the written plan has to stay accurate. Any departure during implementation should therefore be recorded in the plan within the same commit, and a hook is one option for keeping plan and code in step. A solid plan often means the work is done in one pass. The file in question is plan.md, which Anthropic's "The AI-native SDLC playbook" places in the audit trail and uses as the reference for the PR review play in its Deploy stage, Stage 5.